**Troubleshooting guide: QuickDesign UGC videos rendered with Seedance 2.0 R2V**

The UGC video pipeline of the QuickDesign skill assembles talking-avatar videos from segments generated by Seedance 2.0 reference-to-video (`seedance-2.0-r2v`). Several faults trace back to rules in its pipeline document.

**The speaker sounds like 2-3 different people across cuts.** The likely cause is a skipped `--reference-audio` flag. Seedance 2.0 picks a different voice per call when that flag is absent, so the document calls the step not optional on multi-segment videos. The flag passes Segment 1's extracted audio to the later segments. A text-to-speech (TTS), voice-clone and lipsync chain is not the remedy: those chains are retired in this skill, and Claude is told to use the `audio_urls` audio reference rather than propose one.

**The face changes between segments.** Check the angle-shifted reference images. The image model nano-banana-2 occasionally drifts the face when the angle change is hard. Verify identity on each edit and regenerate any drifted one before sending it to Seedance 2.0.

**The scene no longer looks continuous.** Something other than angle, framing or facial expression was probably altered. Those three are the only permitted differences between segments, and a change of wardrobe, setting or lighting breaks visual continuity.

**The closing segment is frozen.** The reference was probably a "still life", showing the subject already in the final pose (lying down, fully relaxed, hands at sides). The document says this leaves Seedance 2.0 nowhere to go and yields 11 seconds of frozen output. Replace it with an action-loaded image, the subject caught mid-gesture, and write the action line with motion verbs.